A request that asks Claude to skip thinking can fail with a 400 for two reasons. The model may be Opus 5.6, Sonnet 5.6 or Opus 5.5, where no effort level permits it. Or the model is Claude Opus 5 with effort set to `xhigh` or `max`, above the `high` limit under which Opus 5 allows it. In the Anthropic PHP SDK, the setting in question is this one:

```php
thinking: ['type' => 'disabled'],
```